A hobbyist making a trivia game asks Claude for a dictionary of athletes and passes the reply straight to Python's JSON parser, which fails. Printing the reply shows a friendly sentence sitting above the data.

The Claude Cookbook recipe "Prompting Claude for 'JSON mode'" (March 3, 2024), which runs on the legacy `claude-haiku-4-5`, showed the same default behavior. Its plain request was "Give me a JSON dict with names of famous athletes & their sports." The reply opened with "Here is a JSON dictionary with names of famous athletes and their respective sports:" and only then gave a well-formed dictionary.

Claude had followed the instruction, but the preamble meant the JSON had to be cut out in code before parsing. The recipe did this by taking everything from the first `{` to the last `}` and handing it to `json.loads`.